**Q: I called the Claude Tag channel list and expected every channel in our Slack workspace. Doesn't it return all of them?**

No. List Slack Channels in Anthropic's beta API returns only the channels of one Slack workspace that are set up for Claude Tag, ordered newest first by `created_at`.

```
GET /v1/organizations/claude_tag/slack_channels
```

A channel gets set up in claude.ai, through Claude's first use in it, or by a Set Up Slack Channel request. Any channel that has not been set up is absent from the response, because Slack is what holds the full list of a workspace's channels. One more case can surprise you: if your organization owns the workspace only through a Slack Enterprise Grid, the request returns 404 until that workspace is set up.